**Copies of an interactive connector's app**

An interactive connector's app, the interface from a connected service that Claude displays in a conversation, can appear more than once. When a user asks Claude to show something else, such as a different project from a task tracker, Claude can add a new copy of the app to the conversation. The earlier copy stays where it was and can be out of date, so the newest copy is the one to work in.